**Choosing a nested document for an ASM field**

Sorting an instrument field into the Allotrope Simple Model (ASM) starts with what the field describes. Settings, parameters and techniques tell how the instrument operated, so they go in the `device control aggregate document`. A sample ID, location or plate identifier tells what was measured and belongs in the `sample document`. A vendor's non-standard field with no ASM equivalent goes in the `custom information document`. This semantic grouping is laid out in the Bio-Research plugin's instrument-data-to-allotrope field classification guide.